A 3D printer maker packaged Claude's access to its firmware repositories under one name, and a Python developer now wants a printout of everywhere in Slack that package is attached. He starts sketching a loop to track page tokens.

He can drop the sketch. The package is a Claude Tag Bundle, and its attachments to channels and workspaces are its targets. The Claude Tag API (beta, Claude Enterprise organizations only) lists them from the Bundle's `capp_` ID, and the Python SDK requests more pages as the loop advances:

```python
import anthropic

client = anthropic.Anthropic()

targets = client.beta.organization.claude_tag.bundles.targets.list(
    "capp_011CZkZjLP1cWxj5EtMmdgbq"
)

for target in targets:
    print(f"{target.id}: {target.type}")
```

`ANTHROPIC_API_KEY` must hold an Enterprise Admin API key with the `read:claude_tag` scope. Each line shows a `btgt_` ID and a type such as `slack_workspace`. Targets don't show all of Claude's access.